**Do I pick just one response when several secrets leak at once? A shared handover note held both the Beta token and a Tunnels API key for our research preview MCP tunnel in Claude Enterprise.**

No, you work through every case that applies. When the tunnel's page says "Use connect tokens for this tunnel" or shows a **Beta token**, there are three cases:

1. The Beta token could be exposed: an Owner rotates it and contacts your Anthropic account team.
2. A Tunnels API key, cluster, host or Owner's account could be exposed: an Owner begins by revoking each active Tunnels API key.
3. Anything else could be exposed: use the compromise procedure if one of its cases fits, and otherwise the leaked-token steps.

Your note triggers the first two cases, so do both.